A contracts lawyer preparing for a negotiation would like to know what positions she took in her recent vendor deals, which means looking at several engagements at once. In the ai-governance-legal plugin of Anthropic's claude-for-legal repository, each engagement is a separate matter folder, and reading across them is governed by the `Cross-matter context:` flag in the practice-level CLAUDE.md.

According to the plugin's matter-workspace skill, two conditions apply. The flag must be `on` (it is `off` by default), and the user must explicitly ask for the cross-matter read. The skill's example of such a request is "compare our position on liability caps across the last five vendor matters". Turning the flag on does not change everyday behavior: the default is still to load only the active matter unless the user asks for a cross-matter view.